One request to a Claude Managed Agents (beta) agent can lead to more than one workflow run, each an execution of a program that the agent writes to run many agents. Say the first run finds which contracts have a change-of-control clause. On reading that result, the agent might decide to start a second run before it answers. A client that concluded at the first ending would miss the follow-up. Repeat the check for open runs, and watch for a fresh `workflow_run.created`, the event that announces a new run.